A developer building a research assistant for a travel agency wants a Stop button. When a customer realizes the agent is planning a trip to the wrong country, they should be able to halt the work instead of waiting for it to finish.

In Claude Managed Agents, a session is the running agent instance that the client drives by sending events and reading an event stream. Interrupting it needs no special call: `user.interrupt` is sent as a normal event through `events.send`. In the TypeScript SDK, where sessions live under `client.beta`, the Stop button's handler runs this:

```ts
await client.beta.sessions.events.send(session.id, {
  events: [{ type: 'user.interrupt' }],
})
```

After the event is sent, the session continues to a safe boundary and then goes idle.